Every DNS change at Kwame's university goes through a ticket queue, but he can deploy files to his department's website whenever he likes. He wants his MCP server listed under a name based on that site's domain.

The official MCP Registry (currently in preview) has two domain-based authentication methods. DNS authentication relies on a DNS TXT record. HTTP authentication relies on a file hosted on the domain at `/.well-known/mcp-registry-auth`, for example `https://example.com/.well-known/mcp-registry-auth`.

HTTP authentication suits Kwame, since it asks him to serve a file rather than add a record. With either method, the server's name in `server.json` must have the form `com.example.*/*`, where `com.example` is the reverse-DNS form of the domain. The Registry fetches the file from its own infrastructure during `mcp-publisher login http`, so the address has to be reachable by the Registry, not just from his own machine.